`Bash(...)` and `Read(...)` rules in Claude Enterprise managed settings limit what Claude Code can run and what it can open. Bash rules block specific shell commands, and Read rules prevent access to sensitive files:

```
Bash(curl:*)
Bash(sudo:*)
Read(.env)
Read(./secrets/**)
```

The first two target `curl` and `sudo` commands; the last two target the `.env` file and the `./secrets/` directory. Claude Console/API has no native UI for these rules, so there they are pushed via MDM or config management.